Opus, Sonnet and Haiku models that work with the beta browser and computer toolsets in Anthropic's Python and TypeScript SDKs number eight in total:

- Opus: `claude-opus-5-6`, `claude-opus-5-5`, `claude-opus-5`, `claude-opus-4-8`
- Sonnet: `claude-sonnet-5-6`, `claude-sonnet-5-5`, `claude-sonnet-5`
- Haiku: `claude-haiku-5-5`

The toolsets let an agent on one of these models operate a web browser or a desktop through a driver that the developer supplies.